**Questions and answers on Workload Authorization Grant for security teams**

*What is Workload Authorization Grant?*
Usually shortened to WAG, it is an open standard built on OAuth. Agents use it to access tools and systems under a traceable identity and with scoped access. Anthropic introduced support for it on December 8, 2026.

*What benefit does Anthropic claim for it?*
According to Anthropic, enterprises gain more control over and visibility into their agents, so scaling those agents securely becomes easier.

*What goes wrong when a credential is not tied to one agent?*
Anthropic lists three problems. Systems have no way to tell which agent is calling, agents often hold more access than they need, and removing one agent requires replacing the key for every agent.

*How does WAG limit what an agent can do?*
Access is scoped to the agent's permissions, so each agent can be given only the access required.

*Does revoking access disturb other deployments?*
No. WAG involves no shared key, so access can easily be revoked without affecting other deployments.

*Can activity be attributed to an individual agent?*
Yes. Each agent can be traced across systems. An MCP server that accepts WAGs lets agents take actions in it, and every request it receives that way is tied to a specific agent.

*Which companies support WAG in their MCP servers?*
Anthropic's announcement named two, Datadog and PostHog.